**What comes back after a successful update of the RBAC group default Claude Code managed settings?**

`POST /v1/organizations/claude_code/managed_settings/rbac_group_default` responds with a `BetaClaudeCodeRBACGroupDefaultManagedSettings` object. A sample 200 response, with placeholder contents in `settings`, looks like this:

```json
{
  "settings": {
    "foo": "bar"
  },
  "type": "claude_code_rbac_group_default_managed_settings",
  "updated_at": "2019-12-27T18:11:19.117Z"
}
```

Three fields appear there: `settings`, `type` with the value `"claude_code_rbac_group_default_managed_settings"`, and `updated_at`, a timestamp. The object name starts with `Beta`, and the Claude Code Managed Settings API is indeed in beta, open only to Claude Enterprise organizations and reached with the header `anthropic-beta: ce-claude-code-managed-settings-2026-10-06`.